**A server that takes a minute to start**

Olumide's MCP server loads a large index at launch and needs about fifty seconds. The MCP Inspector gives up after thirty, so he has been retrying until a warm start gets through.

His server's entry in the Inspector catalog file can set three time limits, all in milliseconds:

- `connectionTimeout` is the connect-time timeout. It defaults to `30000`, and `0` disables it. Values above `2147483647`, the longest a timer can wait, are clamped to that number.
- `requestTimeout` is the per-request timeout.
- `taskTtl` is the TTL (time to live) for tasks created with **Run as task**, and it defaults to `60000`.

Raising `connectionTimeout` solves Olumide's problem. He also sets the other two for his slow tools:

```json
{
  "command": "node",
  "args": ["build/index.js"],
  "connectionTimeout": 90000,
  "requestTimeout": 120000,
  "taskTtl": 300000
}
```